Lost commit history is the main risk of letting an agent write to a branch in self-hosted Claude Managed Agents. Agents can force push wherever pushing is permitted, and blocking a force push is something only the Git host can do. Protect the branches that matter on the host itself. Then review which branches you have exposed through `git.allowed_push_refs` in the settings file, remembering that an entry ending in `/` takes in all branches beneath it.